**ES modules racing the Zoom Video SDK CDN script**

Code inside `<script type="module">` can run before the CDN build of the Zoom Video SDK for Web has loaded. The remedy in the Zoom plugin for Claude is to hold off on `createClient()` until `typeof WebVideoSDK !== 'undefined'`, checking every 100 ms and giving up with the error 'SDK failed to load' after a timeout that defaults to 10000. The function that does this waiting is named `waitForSDK`.

```javascript
function waitForSDK(timeout = 10000) {
  return new Promise((resolve, reject) => {
    if (typeof WebVideoSDK !== 'undefined') {
      resolve();
      return;
    }
    const start = Date.now();
    const check = setInterval(() => {
      if (typeof WebVideoSDK !== 'undefined') {
        clearInterval(check);
        resolve();
      } else if (Date.now() - start > timeout) {
        clearInterval(check);
        reject(new Error('SDK failed to load'));
      }
    }, 100);
  });
}

// Usage
await waitForSDK();
const ZoomVideo = WebVideoSDK.default;
const client = ZoomVideo.createClient();
```